**I'm debugging my MCP server's login flow and want to go through OAuth from scratch each time I start the MCP Inspector. Can I stop it remembering tokens?**

Yes. The environment variable `MCP_INSPECTOR_PERSIST_TOKENS` limits which acquired tokens the MCP Inspector keeps. It takes three values:

| Value | Effect |
| - | - |
| `all` | The default. All acquired tokens are kept. |
| `access` | Refresh tokens are not kept. |
| `none` | You re-authorize on every run. |

Your case calls for `none`:

```
MCP_INSPECTOR_PERSIST_TOKENS=none
```

Whatever tokens are kept go to the Inspector's secret store, which is the OS keychain when one is reachable, and not to `oauth.json`. Under `none`, a server's DPoP key (used for sender-constrained tokens) is not persisted either.